The marketing site for a parking-permit service is taking over the root domain, so a developer plans to repoint the login app's homepage to `app.example.com`. If anything goes wrong, he figures he can simply switch it back.

On a live Sign in with Claude (beta) OAuth app, that rollback doesn't help. Adding, removing, or changing the homepage's hostname limits sign-in to test users until Anthropic approves the change. Moving to a subdomain counts, and so does merely adding or dropping `www.`. Restoring the old value leaves the limit in place.

The choice of hostname matters as well: one that contains or imitates `claude` or `anthropic` also restricts sign-in to test users. Before editing the homepage in the Claude Console, he should expect that ordinary customers can't sign in until approval, and that the **Test users** list holds at most 10 people.